**If I just typed "hi" or "testing" into Claude.ai, would a chat like that have counted in Anthropic's AI Fluency Index?**

A chat like that would have been screened out. The AI Fluency Index, Anthropic's February 2026 study of behaviors that show skilled collaboration with AI, kept only substantive exchanges with multiple back-and-forths. Before the behaviors were measured, a screener removed four kinds of conversation: greetings, single-word exchanges, test messages, and pure chitchat. The resulting sample was 9,830 Claude.ai conversations from one week in January 2026. Because of this filtering, the results describe Claude.ai users who engaged in multi-turn conversations, and Anthropic presents them as a baseline for that population, not a universal benchmark.